`VaultID` and `SessionID` are the parameter fields that carry a parent ID when the Go SDK updates a nested object in Claude Managed Agents. `Vaults.Credentials.Update` takes the credential ID positionally and `VaultID` in its params. `Sessions.Resources.Update` takes the resource ID positionally and `SessionID` in its params. The arrangement differs for `Vaults.Credentials.New` and `Sessions.Resources.List`, where the parent ID (`vault.ID`, `session.ID`) is the positional argument.

```go
// Parent ID positional
listed, err := client.Beta.Sessions.Resources.List(ctx, session.ID, anthropic.BetaSessionResourceListParams{})

// Child ID positional, parent ID in params
_, err = client.Beta.Sessions.Resources.Update(ctx, listed.Data[0].ID, anthropic.BetaSessionResourceUpdateParams{
    SessionID:          session.ID,
    AuthorizationToken: "ghp_your_new_github_token",
})
```